Plugin versions are one of the five resources in the Plugins API, which is available to Claude Enterprise organizations only. Each version freezes a plugin's files as they arrived in a single upload, and it never changes afterward. A version reports `display_name`, `description`, `manifest_version`, `content_scan`, `components` and `reach` for its own files, mirroring the fields that the plugin shows for its served version. It also carries `release_notes`, the text sent with the upload and displayed in claude.ai's version history, and `created_by`, which identifies the uploader.